Spend limits in the Claude apps gateway, a self-hosted service between Claude Code and Claude on Google Cloud, can be set per user, per identity provider (IdP) group or organization-wide. The period can be a day, a week or a month. A group or organization cap works as a per-developer default that each member inherits. It is not a shared pool.